**Review comments on a draft preserved-thinking migration report**

The draft under review covers a Claude API chat integration on Claude Fable 5.2, where earlier `thinking` blocks stay valid only if the system prompt, tools and messages before them come back unchanged. Its outline was:

```
1. Baseline: count of failed requests
2. Causes: listed alphabetically by file
3. Changes: one combined patch
4. Done
```

**On item 1.** Put the assumptions first: scope, traffic classes, platform and model, enforcement status, quality bar. Then replace the request count with the share of conversations that break, the median and range of the first-break turn, and the slice's replayed-thinking coverage.

**On item 2.** Sort by reasoning lost, and use the required columns: `Pattern | Site (file:line) | Traffic class | Deliberate? | Conversations affected | First-break turn | Reasoning lost (turns)`.

**On item 3.** Split the patch so that every cause has a single diff, numbered by when it is applied. Give each a before-and-after break share. Tag it *applied and measured* if it was run and measured, *proposed* if only the effect is expected, and *needs an eval* if it affects behavior and no eval exists (safety fixes aside).

**On item 4.** The ending is missing. State where the production setting (`"error"` or `"drop_block"`) was set, where the CI replay runs, and where the alert lives. Finish with the next step or the approval you need, which may be a measurement budget, an eval that must exist first, or "no changes recommended". That last result counts as a success when the slice replayed thinking on most turns and nothing was dropped.